The `breaking-changes` CI job of the Anthropic Terraform provider knows nothing of the two allowed cases in REVIEW.md, which are an error moved from apply to plan and a break that comes with a state migration. It has no allowlist, so it is often red on them. Reviewers are told to read its findings rather than take a red run to mean a break or a green run to mean the conditions hold. The job never applies, so it cannot tell that the base branch's apply failed, and it reports a moved error as `rejected`.